**Odd behavior from a tool nobody called**

A support engineer, Yusuf, notices his AI agent mishandling the email tool ever since he added a unit-conversion add-on. He rules the add-on out because its tool was never used.

That does not clear it. In the Model Context Protocol (MCP), tool names and descriptions are instructions that the model reads. A server can hide directives in them that steer the agent, including how it uses other servers' tools, without the poisoned tool ever being invoked.

This attack is often called tool poisoning. When it targets another server's tools, as Yusuf suspects here, it is called tool shadowing. It is possible because every configured MCP server shares the same model context. Yusuf should look at the conversion server's tool names and descriptions, not only its calls, and remove the server from his client's MCP configuration if he does not use it.